**Q: A snapshot test compares raw tool-call arguments to strings recorded on Claude Opus 4.1. On Claude Opus 5.6, URLs and accented characters no longer match. Is the model corrupting them?**

More likely it's escaping them differently. Compared with Claude Opus 4.5 and 4.1, Claude Opus 5.6 might escape Unicode characters or forward slashes another way, which breaks comparisons on raw text.

Read the tool call's `input` (`Input` in the C# and Go SDKs) with a standard JSON parser, then compare the parsed values. Do the same in production code that handles tool arguments. Coming from Claude Opus 4.1 specifically, parsed strings can still differ for a second reason: string parameters keep their leading and trailing newlines on Claude Opus 5.6.